**Letting Claude see recent terminal output and open tabs in VS Code**

While working in VS Code, Claude can look at the terminal commands you ran recently, including what they printed, and can get a list of the tabs you have open. If you want a prompt before either happens, or want one disabled, permission rules handle each separately. These abilities come from tools added to Claude Code for VS Code in release 2.1.345, dated December 10, 2026.